**Q: When Anthropic studied how people use Claude Cowork, did it group usage by profession? Can I look up what share came from, say, lawyers?**

No. Anthropic's study "How people are using Claude Cowork," which sampled sessions from May 11–31, 2026, sorted each session by the work being done in it. The job title of the person at the keyboard played no part in the classification. The study's taxonomy, a scheme of 20 categories of work, describes tasks, so a figure such as 1.3% for legal and compliance work tells you that this share of sampled sessions involved that kind of task. It does not tell you that 1.3% of users were lawyers. A lawyer who used Cowork to reconcile a spreadsheet would be labeled by that task.